A cooking assistant has a "short answers" button that users tap mid-chat when their hands are busy. The TypeScript developer wants to pass that switch to Claude as an operator instruction and starts searching for a beta flag to enable.

None is required. Mid-conversation system messages in the Claude API need no beta header and use the regular `client.messages.create`. The top-level `system` stays stable and cached, and the new instruction follows the latest user turn:

```typescript
const response = await client.messages.create({
  model: MODEL_ID, // must support mid-conversation system messages
  max_tokens: 16000,
  system: [
    { type: "text", text: STABLE_SYSTEM, cache_control: { type: "ephemeral" } },
  ],
  messages: [
    ...history,
    { role: "user", content: userMessage },
    { role: "system", content: "Terse mode enabled - keep responses under 40 words." },
  ],
});
```

`history` holds earlier turns and `STABLE_SYSTEM` the fixed instructions. The feature is model-gated, and unsupported models return a 400 error.